A chess-coaching app already passes its history-handling tests on Claude Fable 5.1. Adding Claude Opus 5.5 for game reviews, the developer writes a looser code path that trims old moves, assuming this model ranks below and skips the strict checks.

That assumption is wrong. For preserved thinking, Claude Opus 5.5 sits beside Claude Fable 5.1, not under it. Both run the prefix check, which confirms that the conversation before a replayed thinking block is unchanged, and every rule about Claude Fable 5.1 running it holds for Claude Opus 5.5. Delete the looser path and use one for both.

The difference is who reads whose blocks. Claude Fable 5.1 reads Claude Opus 5.5's thinking, while Claude Opus 5.5 reads none from Claude Fable or Claude Mythos models, so that belongs in the routing logic.